A program director at a utility hears that the rewritten meter-reading module passed every check. He asks whether that counts as the go-ahead, and what the team should tackle now.

It does not count as the go-ahead. In the Code Modernization plugin for Claude Code, the `modernize-verify` command says of its PROVEN verdict: "it is evidence, not approval." A script computes the verdict by fixed rules, and Claude shows the sign-off block blank. A named person then signs this file, where `$system` is the system's name:

```
analysis/$system/VERIFICATION.md
```

After the signature, the next step is one of two things. The team either moves to the next module in the brief, or runs `/code-modernization:modernize-harden $system`. For the director, the first task is therefore to have a named person sign the file.